# Three Testimonials on Anthropic's Claude for Government Page

Anthropic's Claude for government page carries three testimonials, concerning California, Rwanda, and Alberta. None of them has a named speaker, and the claims in each belong to the person quoted.

**California: supporting workers.** The speaker describes using Anthropic technology "the California way: responsibly, transparently, and in service of people." In this view AI should not replace the human work of government. It should help workers move faster, solve problems more effectively, and deliver better results for Californians.

**Rwanda: national scale.** "This partnership with Anthropic is an important milestone in Rwanda’s AI journey," the second testimonial begins. Its stated goal is to keep designing and deploying AI solutions that apply at a national level to strengthen education, advance health outcomes, and enhance governance, with an emphasis on the country's own context.

**Alberta: security.** The third speaker says the government is responsible for protecting the sensitive information that Albertans entrust to it. The claim is that using AI to find and fix vulnerabilities across its systems accomplished in hours what would have taken years.

**Use cases on similar themes.** Anthropic presents its government use cases separately from the testimonials. In one, a plain-language assistant answers residents' questions on food assistance, health coverage, and housing support at any hour, while a caseworker receives eligibility decisions and incomplete cases. In another, Claude combines datasets from different departments, reveals the overlap between health and education outcomes, and drafts briefs with interventions that those departments can run jointly.